Moving refusal-retry code to Amazon Bedrock, Amazon Bedrock (bedrock-runtime) or Claude Models on Google Cloud (Google managed) can mean changing the beta header for fallback credit, the Messages API beta for cheaper retries on another model. Those three platforms list only `fallback-credit-2026-07-01` and `fallback-credit-2026-06-01`. Two further values work for this feature on Microsoft Foundry, the Claude API, Claude Models on Google Cloud (Anthropic managed) and Claude Platform on AWS, but aren't among the listed options on the other three: `server-side-fallback-2026-06-01` and `server-side-fallback-2026-07-01`.